**Q: How do Shahboz Ibragimov's agents pick up his writing style? Does he have to correct each one separately?**

A: He reports that one correction carries across agents. All the agents in the Nakama, his fleet on Claude Managed Agents, read and write the same memory store, so any of them can use what the others have learned. The agents compare their drafts with the emails he actually sent and save each difference as a note on how he would phrase it. They also keep new information found while researching answers in internal docs and official websites. In October 2026 the Anthropic Japan sales rep wrote: "I fix a phrasing once in Henji's drafts, and Sabaki and Nokori stop making the same mistake." Henji drafts replies, Sabaki triages leads, and Nokori drafts meeting follow-ups.